The Messages API is the only API that supports client-side fallback, the Claude SDK middleware that retries a refused request on fallback models you choose. The feature has beta status and covers select models, with a list that differs by platform. Its middleware handles calls to the SDK's beta Messages methods, such as `client.beta.messages.create` in Python. Claude Managed Agents doesn't offer client-side fallback.